**My token count ignores the work done by subagents**

*I log `usage` from the result message in the Claude Agent SDK. Since my agent began delegating to subagents, cost went up but tokens barely moved. What should I log?*

Switch to `modelUsage` in TypeScript or `model_usage` in Python. The result's `usage` field counts only the top-level agent loop, so tokens consumed inside subagents never get added, and it undercounts as soon as any nesting occurs. `total_cost_usd` does include subagent requests along with the top-level loop, which explains why your cost rose while the token count stayed flat. `modelUsage` / `model_usage` covers the same whole tree and splits it by model, making it the right field for complete token accounting.